The Sources section of `preferences.example.md` in Anthropic's daily-brief quickstart lists what the scheduled agent reads before it writes its weekday Slack brief. It has one list for Slack and one for GitHub, both filled with placeholder values:

```markdown
## Sources

Slack channels to read (the bot must be a member of each):

- `C0123456789` (#example-support)
- `C0234567891` (#example-escalations)

GitHub repositories to read (open pull requests where the reader is a requested reviewer or the author):

- `example-org/example-repo`
```

Slack channels are given by channel ID, with the channel name in parentheses.